**Someone at standup blamed "silent invalidators" for our Claude cache misses. What are those, and how do we design around them?**

A silent invalidator is a change that breaks Claude API prompt caching without notice. The cache is a prefix match, so any byte change invalidates whatever follows it. Typical culprits are `Date.now()` or a UUID in the system prompt, non-deterministic key ordering, and a tool set that varies between calls.

Three design concerns follow from that behavior. Keep the system prompt frozen. Keep the order of your tools deterministic. Decide deliberately where volatile content goes, since a change invalidates everything positioned after it.

To confirm the diagnosis in the TypeScript SDK, log `response.usage.cache_read_input_tokens`. If it stays at zero over repeated requests with a supposedly identical prefix, a silent invalidator is at work.